**Q: Is Linked billing generally available yet, or still prerelease? I have to give our architecture review a status, plus any header we'd have to send.**

Put it down as beta. Linked billing is a feature of Claude Platform OAuth that lets a customer's own Claude organization pay for the Claude usage in your product. Its required beta header is `user-profiles-billing-2026-10-01`, and only Claude API requests that send the `billing_policy` field need it.

Your reviewers should also see the warning that comes with it. Claude Platform OAuth is a Beta Service, meaning prerelease software provided under your agreement with Anthropic. Endpoints, parameters, and behavior can change during the beta, and it might not be suitable for production use.